Three `description` strings appear in the excerpt below, taken from a tool definition that the Claude API's Java SDK generated for its beta tool runner, the helper that runs tools on Claude's request. The top-level one traces back to `@JsonClassDescription("Add two numbers together")` on the input class. The two nested ones come from `@JsonPropertyDescription` placed on the public fields `a` and `b`. The package for these Jackson annotations is `com.fasterxml.jackson.annotation`.

```json
{
  "description": "Add two numbers together",
  "input_schema": {
    "properties": {
      "a": { "description": "First number", "type": "number" },
      "b": { "description": "Second number", "type": "number" }
    }
  }
}
```